**Wrong Java version after installing Nextflow**

Java 11 is the minimum version for Nextflow; later versions also qualify. Two commands reveal the state of an install: `nextflow -version` for Nextflow and `java -version` for Java. When the second shows the wrong version, setting `export JAVA_HOME=/path/to/java11` (with the real path to Java 11 filled in) corrects it. The requirement, the checks and the fix all come from the installation guide in the nextflow-development skill of Anthropic's bio-research plugin.